Claude Sonnet 3.5 was introduced in the Claude Platform release note of June 20, 2024 with the phrase "our most intelligent model yet." The wording was Anthropic's own and described the model's standing among Anthropic's models as of that date. The same note reported that Claude Sonnet 3.5 was available across the Claude API, Amazon Bedrock, and Vertex AI.